**Where the MCP Inspector keeps configuration shared by all servers**

Some configuration in the MCP Inspector web client belongs to the whole installation and applies to every server at once. Those shared values are written to a file named `client.json`. The enterprise identity provider's client secret is kept out of that file and placed in the Inspector's secret store instead, and the webhook receiver address is never saved. To edit these values, open **Client settings** from the header. Options for one particular server are found elsewhere, in that server's **Server Settings**.